**As I understand it, compacting a tool runner chat means my app sends Claude one more request asking for a summary. Still true on API version `2026-10-21`?**

That describes client-side compaction, which the upgrade to `2026-10-21` removes from the tool runner in the TypeScript and Ruby SDKs. Compaction means replacing a long conversation with a summary of it. The client-side variety needed a separate request from your program to get that summary. Server-side compaction, the replacement, summarizes the conversation inside the Claude API, so the client no longer makes that extra call.

To have it run automatically, pass the beta `compact-2026-01-12` in the runner's `betas` and add a `compact_20260112` edit under `context_management`, with an `input_tokens` trigger of 50,000 tokens or more. The old options, `compactionControl` in TypeScript and `compaction_control:` in Ruby, are gone.